**I'm reading through the k12-teacher-skills repo for the first time. How is Claude supposed to turn a lesson into Claude Docs, and what happens if that fails?**

The `k12-lesson-plan-creation` skill tells Claude to make one Doc for each document that became a Doc, lesson plan first, titled with the lesson and the document's name. Everything from that document in `lesson.json`, the lesson's content file, goes in, in the same order. A phase heading keeps its minutes, and a `number_line` goes in as a picture. Claude is to read the first Doc back before writing the rest. If a Doc can't be created, that document becomes Design pages instead, meaning printable pages on the lesson's Design canvas, and Claude is told not to mention Docs to the teacher.